**"Not detected" in `/chrome`**

"Not detected" is what Claude Code's `/chrome` command can show for the Claude in Chrome extension. It means the extension is either not installed or is disabled in the browser. Install it or enable it in `chrome://extensions` to resolve the problem. Claude Code's Chrome integration needs extension version 1.0.36 or later, available in the Chrome Web Store.